Trust grows when issues are raised early and wears away when people are caught by surprise. On that reasoning, a status report for leadership should be candid about its risks. This is the second of three writing tips given by the status-report skill in Anthropic's Operations plugin, which users run with `/status-report`.